**Q: In srt, can I hide every home directory but still let the command read the project I'm standing in? My guess is that an allow inside a deny wins for reads.**

Your guess is correct. In Anthropic Sandbox Runtime (srt), `filesystem.denyRead` is an array of paths where reading is denied, and leaving it empty gives full read access. `filesystem.allowRead` reopens paths inside those denied regions and takes precedence over `denyRead`. On macOS, this denies all of `/Users` while keeping the current directory readable:

```json
{
  "filesystem": {
    "denyRead": ["/Users"],
    "allowRead": ["."]
  }
}
```

On Linux, the equivalent pairs `"denyRead": ["/home"]` with `"allowRead": ["."]`, which hides `/home` apart from the current directory.